An M&A lawyer setting up Anthropic's corporate-legal plugin (claude-for-legal repository) can skip several questions by handing over existing documents. A standard diligence request list or an earlier issues memo gives Claude the categories, materiality thresholds and house format directly. Without them, Claude asks one at a time: whether the list is arranged by function (legal/finance/HR) or by document type, the threshold for contract review, the usual virtual data room (Intralinks, Datasite, Box, SharePoint or another), and any AI-assisted review tools like Luminance or Kira. This documents-first order is set by the cold-start-interview skill in its diligence structure step.